**Q: What kinds of rules would a team write for Claude Code itself in CLAUDE.md? A concrete example would help.**

Anthropic's guide "Scaling agentic coding across your organization" shows four such rules in its sample project-level CLAUDE.md, under the heading Claude Code Guidelines:

```markdown
## Claude Code Guidelines
- Always run tests before committing: `npm test`
- Use TypeScript for all new modules
- Follow our API naming convention: `/api/v2/tasks/{resource}`
- Security: Never commit API keys or database credentials in code
```

They cover a workflow step (tests before each commit, with the command to run), a language requirement for new modules, the project's API naming convention written out as a path pattern, and a security rule about keeping API keys and database credentials out of committed code. TypeScript and the path pattern are specific to the guide's sample project, a cloud task scheduler.